The organization developer role on Claude Platform allows creating personal Developer API keys (keys that act as you) in two scopes: the organization, and any workspace that the developer is a member of. The default workspace works differently because it has no member list. There, organization developers and organization admins can create personal keys and legacy workspace keys. Service account keys are outside this role, since they are reserved for organization admins.